**I've got a pile of individually tested latency tweaks for my Claude API app. Which sets do I actually try together? Surely not every permutation?**

No, a full cross is unaffordable on any real eval. A measured latency search uses this short list:

1. Every change off.
2. Every kept change that isn't a trade switched on. A kept change did its job when measured alone, and a trade is one that costs quality or money.
3. The second set plus, in turn, each trade and each "can't tell" change still in play, meaning its result was within the noise but its point estimate was favorable.

Changes whose effect you sized from logs aren't crossed with the others.